**Q: What do I need installed before setting up the Long-Horizon Coding Agent Demo?**

The demo in anthropics/riv2025-long-horizon-coding-agent-demo lists five prerequisites. You need an AWS account with access to Bedrock AgentCore, a GitHub repository with Actions enabled, Docker on your local machine, the AWS CLI and CDK configured, and the `agentcore` command-line tool, which installs with:

```bash
pip install bedrock-agentcore
```

One caveat applies to that last tool. According to the README, the `agentcore launch/push/build` subcommands are broken, and the repository's `make` targets, such as `make deploy-infra` and `make create-runtime`, should be used in their place.